Using a domain of one's own and taking off the WeInc badge both require a paid WeInc plan. A user who is content with a weinc.app address pays nothing to have the copy made and published there. WeInc divides free from paid this way for websites built through its Claude plugin, Copy Any Design.